Having a model on your own account doesn't decide whether you can use it in a Slack channel, and lacking it there doesn't decide it either. Channel conversations with Claude follow the set of models the organization permits, independent of any one member's account access. This rule belongs to Claude Tag, the Team and Enterprise feature for working with Claude in Slack, where the channel options, including Opus and Sonnet models, come from that organization-level list. Individual plans and third-party deployments don't include it.